# How to print Claude's text live in a Rust terminal program

This recipe shows text from the Claude API on screen piece by piece, using the Rust SDK's streaming call. It assumes that you already have a `client` and request `params`.

1. Import the standard library trait `std::io::Write`. It provides the `flush()` method that step 5 calls on stdout.
2. Set the output limit on the params before you send them. A large value such as 64,000 is written `let params = params.max_tokens(64000);`, and the resulting `params` goes into `create_stream`.
3. Pull events one at a time with `try_next()`, awaiting each call inside a `while let Some(event)` loop.
4. Ask each event for its text with `event.text_delta()`. The result is optional, so match it with `if let Some(text)` and let events without text pass by.
5. Write the fragment with `print!("{text}")`, then call `std::io::stdout().flush()?` so that it appears right away. Use `print!` rather than `println!`, which would add a line break after every fragment.

Put together, the steps look like this:

```rust
use std::io::Write;

let params = params.max_tokens(64000);
let mut stream = client.messages().create_stream(params).accumulate().await?;
while let Some(event) = stream.try_next().await? {
    if let Some(text) = event.text_delta() {
        print!("{text}");
        std::io::stdout().flush()?;
    }
}
```

The flush sits inside the `if let` block, directly after the print, so it runs once for every piece of text received. The `accumulate()` call in the chain makes the stream build the final message as well, in case the program needs it after the loop.